Newly responsible for his company's Slack tools, Kofi is asked to change what Claude can access in one channel and to review how it behaves across the whole company. He can't tell where either job is done.

Both happen at `claude.ai/admin-settings/claude-tag`, where Claude Tag access and organization-wide behavior are set. Settings apply per scope, which is a channel, a workspace, or the whole organization. Each scope has its own page on the **Channels** tab under **Claude's access**, so Kofi opens the channel's page for the first request. The **Slack** page in the same place covers the whole organization, which serves the second.

His role matters. Most of these controls need the Owner role or, on the Enterprise plan, the **Claude Tag Admin** permission.